"Where is it even looking?" asks an engineer whose subtitle-translation worker ignores the Anthropic settings he mounted at `/srv/subtitles/anthropic`. His stopgap copies the folder into the home directory at startup.

The Claude SDK reads profiles, the named configuration files it shares with the `ant` CLI, from a configuration directory that it locates in a fixed order:

1. `$ANTHROPIC_CONFIG_DIR`.
2. `~/.config/anthropic` on Linux and macOS.
3. `%APPDATA%\Anthropic` on Windows.

Because the variable comes first, pointing it at the mount makes the copy step unnecessary:

```bash
export ANTHROPIC_CONFIG_DIR=/srv/subtitles/anthropic
```

A profile named `production` then lives at `/srv/subtitles/anthropic/configs/production.json`. Without the variable, his Linux worker uses `~/.config/anthropic`, which is why the mounted folder went unread. A Windows machine would use `%APPDATA%\Anthropic`.